Sofia, a systems administrator at a university lab, saved new Claude Code settings in the Enterprise Admin Console on Monday. She wants to know which sessions picked them up without walking from desk to desk.

The lab's OpenTelemetry collector, entered as **OTLP endpoint** on the console's **Telemetry & updates** page, holds the answer. Claude Code sends a log event named `claude_code.managed_settings_resolved`. It shows that Claude Code received the console settings when two attributes match:

- `managed_settings.trigger` is `startup`.
- `managed_settings.sources` includes `remote`.

Sofia filters on both and reads the `session.id` of each record. Receiving the settings is a separate matter from loading hooks, which `claude_code.hook_registered` reports. Versions before Claude Code 2.1.336 ignore hooks from the console, and a signed-out developer's sessions send nothing.